A baseline, a denominator and a bounded conclusion are the elements that one skill in the Claude marketplace plugin LinkedIn Posts Skills - Automations.app builds into a LinkedIn results post or case study. The draft is meant to be truthful and draws on evidence that has been cleared for permission. That skill is `linkedin-evidence-case-study-post`.